**One follow-up, no drilling**

Because an open question can be asked again once it matters in a real review, there is no need to press a lawyer for full detail during setup. A terse reply such as "aggressive" may get one clarifying question, for instance whether the user sends a cease-and-desist letter at first sighting or only after a brief outreach, and then Claude is to move on. This limit on follow-up questions is set by the cold-start-interview skill in the ip-legal plugin of Anthropic's claude-for-legal repository.